**Reading a short program line by line: auto-resume in the Anthropic Python SDK**

The program below uses Resumable Messages, a beta feature that lets one assistant turn pause and continue in later requests by means of a resumption token.

```python
from anthropic import Anthropic, BetaAutoResumeMiddleware

client = Anthropic(middleware=[BetaAutoResumeMiddleware(max_resumes=3)])

with client.beta.messages.stream(
    model="claude-opus-5-6",
    max_tokens=32768,
    messages=[{"role": "user", "content": "Write a 20,000-word guide to SQL indexes."}],
) as stream:
    response = stream.get_final_message()

print(response.stop_details)
```

**The import.** Both the client class and the middleware come from `anthropic`.

**The constructor.** The middleware is attached when the client is created, and `max_resumes=3` caps each turn at three resuming requests.

**The call path.** Automatic resuming applies to requests made through `client.beta.messages`. For those, the SDK turns the feature on and sends the beta header.

**What is absent.** The call has no `resumption` or `betas` argument. A request made without the helper has to opt in by itself, with `resumption={"type": "enabled"}` and `betas=["resumption-2026-10-08"]`, which corresponds to the header `anthropic-beta: resumption-2026-10-08`.

**The stream and the final message.** If `claude-opus-5-6` pauses and the SDK resumes, the stream doesn't show the output from before the pause a second time, and `response` holds the output of all the requests. Each of those requests is billed by the API.

**The last line.** A single combined response is no proof that the guide is complete. The turn can remain unfinished if it reaches the limit of three or gets no token, so the program has to check the last response before treating it as done.